A game studio's localization lead, Ingrid, uses Claude through the studio's Google Cloud project. A bulk run of dialogue translations was submitted earlier, and she wants to pull the translated lines from a terminal where `gcloud` is available.

The endpoint she needs is Retrieve Message Batch results, which streams the results of a Message Batch (a group of requests) as a `.jsonl` file. On Google Cloud (Anthropic managed), the curl call looks like this:

```bash
curl https://claude.googleapis.com/v1/projects/$ANTHROPIC_GOOGLE_CLOUD_PROJECT/locations/global/workspaces/$ANTHROPIC_GOOGLE_CLOUD_WORKSPACE_ID/invoke/v1/messages/batches/$MESSAGE_BATCH_ID/results \
    -H 'anthropic-version: 2026-10-21' \
    -H "Authorization: Bearer $(gcloud auth application-default print-access-token)"
```

Ingrid supplies three values, all in the URL: the project, the workspace ID and the batch ID. The location segment in this example is `global`. Since results may arrive out of request order, she uses each line's `custom_id` to put the dialogue back in place.